**Add a channel rule… and the Auto-join channels table**

**Add a channel rule…** is an option under **Add** on the **Channels** tab, found under **Claude's access** at `claude.ai/admin-settings/claude-tag`. Its dialog asks an Owner for all workspaces or one under **Applies to**, a **Channel name pattern**, and a **Bundle**. The result is a Claude Tag channel rule, which attaches the bundle to Slack channels matching the pattern. The **Auto-join channels** table creates rules too. It sits under **Channels** on the **Advanced** tab of the **Slack** page or a workspace's page. Select **Add bundle** on a pattern's row, using **Add pattern** first if the pattern is missing.